A DevOps engineer has blocked SSH pushes from his agent's sandbox. The refusal message is generic, and he wants it to tell the model what was blocked and which route is approved.

Anthropic Sandbox Runtime (srt) offers `network.deniedDomainReasons` for this. It is an optional map from a `deniedDomains` entry, matched by exact string, to a model-facing reason. The reason appears in the `<sandbox_violations>` line when that entry denies a connection, and entries without a reason report a generic one. A reason should say what is blocked and name the sanctioned alternative.

```json
{
  "network": {
    "allowedDomains": ["github.com"],
    "deniedDomains": ["github.com:22"],
    "deniedDomainReasons": {
      "github.com:22": "SSH pushes to GitHub are blocked; use an https:// remote"
    }
  }
}
```

Because matching is by exact string, the key must be spelled exactly like the `deniedDomains` entry, port included.